**I already restrict the API port with my own NetworkPolicy. Surely the stricter policy wins when I enable the egress gateway for self-hosted Claude Managed Agents on Kubernetes?**

It doesn't. Network policies add up, so a connection passes if any single policy admits it. The server chart upgrade that turns on the egress gateway adds a policy over the servers' pods that admits every source on port 8400, the API's port. Your limit on 8400 then stops working. Setting `egressGateway.ownAPIPortPolicy: true` lets you keep it.

That new policy also closes port 9464, the metrics port. If Prometheus scrapes it and you haven't set `ownAPIPortPolicy`, put Prometheus's namespace in `server.telemetry.prometheus.scraper.namespace` in `cma-server-values.yaml`.